**`amount` is null on a spend limit. So spending there is unlimited?**

Not necessarily. In the response from the Claude API's beta List Spend Limits endpoint (`GET /v1/organizations/spend_limits`, called with `anthropic-beta: spend-limit-reads-2026-09-26`), a null `amount` tells you one thing: no numeric cap is configured at that scope. The scope is what that particular limit applies to, such as a user or the organization. The null value doesn't settle whether a limit applies in practice; the effective report is where you see that.

It's also different from zero. A numeric cap is always a non-negative integer string in the currency's minor unit, for example "50000" for $500.00, so keep null as a separate case in your code.